"Move now" is the button that commits a personal Claude account's migration into a Team or Enterprise organization. Until it is clicked, nothing changes; after that, the move can't be reversed. The last screen before confirming lists what will and won't move from that particular account. The content that moves is identical whether the person started the migration or an Enterprise admin claimed the account, and there is no way to select individual chats to bring along.